**Telling JSON resources from plain text resources in MCP**

One resource from a Model Context Protocol (MCP) server may come back as JSON and another as plain text, so a client cannot treat every response the same way. Plain text goes back to the caller unchanged, but JSON has to be parsed first. The client decides by looking at the MIME type, the label for the content's format, which a Python client finds in `resource.mimeType`.

```python
if resource.mimeType == "application/json":
    return json.loads(resource.text)

return resource.text
```